Mei is sketching database tables for a research tool at a university lab. Her first draft has one row per agent session, with a single column for "the" line of work. Then she wonders whether a session can ever hold several lines of work, or none at all.

In Managed Agents, a beta feature of the Claude API, these lines of work are called threads: execution threads within a session. Each session has one primary thread plus zero or more child threads. A session therefore always has its primary thread, and it may have no children or many.

Mei moves threads into a separate table keyed by session ID and thread ID. Those same two values fetch any one thread through the beta Get Session Thread endpoint, `GET /v1/sessions/{session_id}/threads/{thread_id}`, which returns a `BetaManagedAgentsSessionThread` object.